**How long do my Claude requests keep working if Anthropic loses write access to my S3 bucket?**

*We use customer-owned storage with Enterprise Frontier Safeguards. If the bucket breaks, does the workspace go down right away?*

It doesn't go down right away. With Enterprise Frontier Safeguards (EFS, in beta) and customer-owned storage on Amazon S3, a grace period of up to 24 hours applies while Anthropic can't write to a bucket that holds Sealed Safety Data. Requests keep working during that period. Once it's over, Anthropic might refuse requests to the workspace. Because the figure is "up to" 24 hours, don't plan around having a full day. Successful requests also tell you nothing about whether the bucket is receiving data, so restore it as soon as you can.